A drive-through ordering company adds a model named `kiosk-model` to its self-hosted Claude Managed Agents server and wonders how the server can know which request options an unfamiliar ID accepts.

The model's entry in `models.settings`, the file-only map of changes to the server's built-in model catalog, supplies the answer. `fast_supported` says whether the model accepts `speed: "fast"`. It is required for a model that you add, with one exception: an ID made of a known model's ID followed by a hyphen and more text. Since `kiosk-model` does not have that form, the field must be present, even if its value is `false`. A second field, `inference_geo_supported`, says whether the model accepts `inference_geo`.

```yaml
models:
  settings:
    kiosk-model:
      fast_supported: true
      inference_geo_supported: false
```

This entry suits a model that accepts `speed: "fast"` and does not accept `inference_geo`.